Whenever someone edits the prompt assembly of a warehouse inventory agent, a teammate sends test calls to the Claude API and squints at the numbers to guess whether repeated input is still being reused. They want a yes-or-no answer that does not depend on who is reading.

A prompt-cache probe has one built in. The probe is a scratch script that sends one representative request twice, byte-identical, and prints the usage meters for both calls. Its rule is that the script exits non-zero if the second request's `cache_read_input_tokens` is zero. That meter counts input tokens read from the cache, so a zero on an exact repeat means that nothing was read from it.

The check applies to the second response specifically. Caching should be re-verified after every prompt-assembly change, and the exit code gives the inventory team the same verdict each time. Every run spends real tokens.